**Code review: the metadata argument in a RAG vector store**

The Python code under review follows the RAG (Retrieval-Augmented Generation) flow of the Claude Academy course "Claude with Amazon Bedrock". Here `chunks` holds the sections of a report, `embeddings` holds one numerical vector per chunk, `user_embedding` is the vector for a user's question, and `VectorIndex` is the course's custom vector database class.

```python
store = VectorIndex()

for embedding, chunk in zip(embeddings, chunks):
    store.add_vector(embedding, {"content": chunk})

results = store.search(user_embedding, 2)

for doc, distance in results:
    print(distance, "\n", doc["content"][0:200], "\n")
```

**Author's question:** The similarity search compares vectors. Is the `{"content": chunk}` dictionary needed at all?

**Reviewer, on the `add_vector` line:** Keep it. This loop is step 3 of the flow, and its purpose is to save each embedding along with its source text as metadata. If only the vectors were saved, a search would give back arrays of numbers, and no response can usefully be generated from those. With the original text in the store, the chunks that a search retrieves are ready to use right away as context for the language model.

**Reviewer, on the final loop:** This loop depends on that dictionary. The `search` method returns (doc, distance) pairs, which is why the loop unpacks two variables per result. The expression `doc["content"]` reads the chunk text from the same `"content"` key that `add_vector` received, and `[0:200]` trims it to 200 characters for display.

**Outcome:** Approved with the metadata argument left in place.